**Provider prices in a hill-climb estimate**

Provider prices are the per-token rates charged by whichever platform serves an app's Claude requests. In an eval hill-climb budget they are multiplied by the token totals of one eval pass to give its dollar cost. First-party prices fit only first-party traffic. For an app on Bedrock, Vertex or another provider, that provider's rates have to be asked for or looked up. Cached reads are priced below base input tokens, and their price differs by model.